A finance administrator at a design agency is sorting out where Claude spending lands. Account managers often pull Claude into four-person Slack conversations to draft client updates, and she has been keeping a spreadsheet of who asked for what, assuming each request counts against that person's seat.

For billing purposes she doesn't need the spreadsheet. Those multi-person conversations are group DMs, and work that Claude Tag (Claude working in Slack) does in a group DM bills to the organization. It doesn't bill to the seat of the user who asked. Claude acts there with its own service accounts, and channel work bills to the organization in the same way.

Seat billing applies elsewhere. In a one-to-one DM between `@Claude` and a user who has connected a Claude account, usage bills to that user's seat.